The `~~category` placeholder is the convention that the Enterprise Search plugin, part of Anthropic's knowledge-work-plugins GitHub repository, uses in its plugin files to refer to tools. Each placeholder, such as `~~chat` or `~~email`, stands for whatever tool the user has connected in that category. `~~chat`, for instance, might mean Slack, Microsoft Teams, or any other chat tool that has an MCP server.